**`claudeServerToolActivity(for:)` sometimes gives me a call with no `outcome`. It seems to happen when my own on-device tool runs too. Did the result get lost?**

It can simply arrive later. In the Claude for Foundation Models Swift package (beta), a turn can involve both a server tool, which runs on Anthropic's infrastructure, and a client-side tool, your `Tool` type that runs on the device. When the model calls a client-side tool in that turn, the server tool's result can land in a later response.

In that case `claudeServerToolActivity(for:)`, the method on a `Transcript.Response` entry, returns the call without an `outcome`. Only `session.transcript.claudeServerToolActivities`, which covers the whole conversation, pairs the call with its result.